The contract for a tax-season FAQ chatbot specifies Claude Opus 4.5, and the bot is expected to run well into spring 2027. Before signing, the developer checks whether that model will last the whole season.

It will not on the Claude API. Claude Opus 4.5 (alias `claude-opus-4-5`, full ID `claude-opus-4-5-20251101`) is deprecated, meaning it is retiring soon, and its retirement date is 2027-01-22. Retired models are no longer available, so the chatbot would lose its model in late January. The suggested replacement is Claude Opus 5.6, `claude-opus-5-6`, and the developer proposes amending the contract to name it.

The January 22, 2027 date holds for the Claude API, Claude Platform on AWS, Claude Models on Google Cloud (Anthropic managed) and Microsoft Foundry. Amazon Bedrock and Claude Models on Google Cloud (Google managed) set their own schedules.